**Q: When I resume an MCP event subscription with `maxAgeMs`, how can I tell whether older events were dropped?**

Check for `truncated: true`. In the MCP Events extension (SEP-3415, created 2026-10-05), `maxAgeMs` sets a replay floor of `now − maxAgeMs`. If that floor advances past the cursor you supplied, the server SHOULD set `truncated: true` on the first response, so you know older events were skipped. The first response is the poll result, the `notifications/events/active` notification for push, or the webhook subscribe response.

The flag can also appear when you never sent `maxAgeMs`. Servers MAY apply their own replay ceiling independent of that parameter, and they MUST signal it with `truncated: true` when they do.